Claude Fable 5.2 sometimes writes little user-facing text during a long run of tool calls. It might also make its first tool call without saying what it is about to do. The first check is on your side: confirm that your client receives the updates the model writes between tool calls, which say what it found and what comes next. Frequent updates matter most in interactive settings.